**Q: I assumed I'd have to put my Claude API key on the sandbox worker machine so it can send tool results back to a Managed Agents session. Is that right?**

It isn't. In a Claude Managed Agents (beta) self-hosted sandbox, the worker holds an environment key, and that key is authorized to post results for custom tools, the tools your own code runs. The worker can answer an `agent.custom_tool_use` event with a `user.custom_tool_result` using the environment key, so your Claude API key never has to be on the worker host.

One platform differs. On Claude Models on Google Cloud (Anthropic managed), you write the worker yourself, and it uses Google Cloud credentials in place of the environment key.